**Q: I'm new to this. How much text can I hand Claude Haiku 4.5 at once, how long can its reply be, and can I send it screenshots?**

The context window of Claude Haiku 4.5 is 200K tokens, which works out to roughly 150k words. Its maximum output is 64K tokens, a limit that applies to the synchronous Messages API.

Screenshots are fine, because Claude Haiku 4.5 accepts both text and images as input. What comes back is text.

If those limits are too tight, note that Haiku 4.5 is a legacy model. The current Haiku model, Claude Haiku 5.5, has a 1M-token context window and a 128K-token maximum output.